Finishing a task does not give a subagent's slot back. Take a coordinator agent that sends out five research tasks per round: after five rounds the session holds 25 child threads (one isolated conversation per spawned subagent), and that is the maximum even though all the reports have already arrived. For a sixth round, the completed threads need to be archived first. This follows from the child thread cap in Claude Managed Agents multiagent sessions (beta), which includes idle threads in its count of 25.